Before adding a new tool to Claude, a freelance copy editor likes to know exactly what comes in the package. He has found a plugin that replaces personal details in a document with stand-in text, and he is puzzled because its list of contents shows what looks like the same name twice.

The Deid plugin from roselabs, listed in the Claude plugin marketplace, includes two components whose names differ only in capitalization. The first, Deid with a capital D, is marked as running on your computer. The second, deid in lowercase, is for working on a document that holds personal information, and it does that work through the Deid application. The two entries under "What's included" are therefore separate parts, each with its own description. The editor also needs a Mac, since the plugin requires the Deid application on one.